**Q: We've got about 140 internal playbooks and I'd like to expose each one as a skill from our MCP server. Is there a cap on how many Claude will take from one server?**

Yes. An MCP server that serves skills to Claude through the MCP Skills extension (`io.modelcontextprotocol/skills`) must keep its skill list within 100 skills and 512 KiB per server. With 140 playbooks you exceed the count, so the server needs to list 100 or fewer.

The list is what your server returns from `skills/list`: one entry per skill, each carrying a `uri`, the `frontmatter`, and the `resources` with their `digest` and `size`. Both ceilings apply, so check the list's total size against 512 KiB as well as counting the skills.